Mei is migrating a retailer's working Claude Desktop setup into the company's web console. Two values that ran fine on the devices are turned away: a custom request header containing a secret token, and the choice of the Claude API as the place where requests go. Both keys are listed as working with the console, so she suspects a typo.

No typo is involved. For Claude Desktop on third-party (3P) deployments, the "Admin Console" badge says that a key works with the Enterprise Admin Console, but the console's hosted configuration refuses some values even of keys that it can hold. An API key or token in a request header is one example, and the Claude API as the inference provider is another.

So although `inferenceCustomHeaders` and `inferenceProvider` both carry the badge, Mei has to leave the token out of the headers and cannot select the Claude API in the hosted configuration.